**Agent owners have already disabled workflows in their definitions. What's left to shut dynamic workflows off across our self-hosted Claude Managed Agents server?**

Move any scheduled deployments or clients on earlier agent versions to the new ones. Then disable the beta feature by adding this to the YAML settings file (not `.env`) and applying the change:

```yaml
workflows:
  enabled: false
```

Test it by trying to create an agent with this multiagent configuration:

```json
{ "type": "multiagent_20261001", "workflows": { "type": "enabled" } }
```

A `400` error that includes `this server runs no workflows` means the setting took effect. Workflow runs that were already open continue until they finish or you end them.